Years ago, a sysadmin named Farah wrote a long one-liner in her SSH config to hop through a gateway server, with a full path to the program and a key option tucked inside. Claude Desktop now shows `Change how you reach <host>’s jump host`.

This message, or a password or code prompt from a jump host (an intermediate machine) reached through a `ProxyCommand`, calls for an edit to `~/.ssh/config` on her computer. One option replaces the `ProxyCommand` line:

```text
ProxyJump <jump host>
```

The other keeps `ProxyCommand` and writes its command in this form:

```text
ssh -W %h:%p <jump host>
```

The rewritten command must use plain `ssh`, not its absolute path. Any other option, such as `-i` or `-o`, moves into the jump host's own `Host` entry, so Farah's key option leaves the one-liner.